On his first week in a corporate finance team, a new hire is handed a blank workbook with three linked tabs already laid out: one for revenue and profit, one for assets and liabilities, one for cash movements. His task is to fill it in, keeping the structure that his manager designed.

The `3-statement-model` component of the Pitch Agent plugin for Claude addresses this kind of job. According to the plugin's marketplace listing, it completes, populates and fills out 3-statement financial model templates. The three statements are the Income Statement, the Balance Sheet and the Cash Flow Statement, which match the tabs in his workbook. The listing says to use it when asked to fill out model templates, so it fits a case where the framework already exists and needs its contents. He would present the request as filling out his manager's template.